**Architecture meeting minutes: resources as code, and who authenticates how**

*Item 1: tooling.* The group compared two ways to manage Claude Platform resources from files. The first is `ant apply`, a command of the Anthropic CLI (`ant`). It is the recommended route for keeping agents, environments, skills, memory stores, vaults and deployments under version control. Dana summarized its model: every resource kind has a file layout of its own, the command infers a file's kind, files reference each other by path, and a CI setup exists for pipelines.

The second is Terraform, which the infrastructure group already runs. Terraform can be used with Claude Platform resources, and resources created earlier can be imported into it. Marco raised one caution: under Terraform the credentials needed vary by kind of resource.

*Decision.* Agent, environment and skill definitions go into a repository managed with `ant apply`. The infrastructure group will trial a Terraform import separately.

*Item 2: credentials.* Claude Platform provides three options: API keys, interactive OAuth login, and Workload Identity Federation, abbreviated WIF. Each suits particular cases, so the group agreed to choose per use (laptops, CI, Terraform) and not to pick one by habit.

*Item 3: configuration details.* Lin asked what happens when a machine holds more than one credential. The WIF reference defines a precedence order among credentials. It also gives the schema of the profile configuration file and the layout of the configuration directory.

*Actions.* Marco lists the credentials for each resource kind in the Terraform trial. Lin checks the CI machines against the precedence order. Dana drafts the `ant apply` CI job.